`$client->beta->agents->create()` has a proper place in a production Claude Managed Agents application written in PHP: one-time setup. It should not appear in the request path, meaning the code that runs each time a request arrives. Agents are persistent, so request-handling code only needs the stored agent ID to start a session. Creating agents and environments from PHP code is intended for cases where they must be provisioned programmatically. Otherwise the recommended route is version-controlled files synced with `ant apply`, a command of the Anthropic CLI.